# Troubleshooting: new Claude Desktop settings fail on old devices or stop the gateway

These symptoms trace back to syntax that Claude Desktop v20.3155.1 (2026-12-24) introduced in two managed settings, `allowedEgressHosts` and `allowedPluginMarketplaces`.

**Some computers reach no host at all.** Versions before v20.3155.1 skip object entries in `allowedEgressHosts`. They also skip `$packageManagers`, the shortcut for GitHub and common package sites. A list made only of these leaves such versions with no reachable host. The outcome differs when the list comes from claude.ai's admin settings: it then counts as unset for those versions, and for Claude Code in a terminal.

**The built-in browser opens only the listed sites.** Look for `$packageManagers` as a plain entry, which also restricts the built-in browser to the list's sites. Move it into the `host` field of an object.

**A marketplace adds no plugins on some devices.** With `installationPreference` set to `by_plugin`, the `plugins` field sets a level per plugin and `*` covers all the others. An older version adds nothing from such an entry, though it keeps the plugins it has, so update every device first. As of that release, Claude Code in a terminal did not read these entries.

**A Claude apps gateway won't start.** Check `gateway.yaml` for two causes: object entries or `$packageManagers` under the older name `coworkEgressAllowedHosts`, and `by_plugin`, which as of v20.3155.1 was not yet usable there.

**Was it a patch release?** Neither v20.3155.2 (2026-12-28) nor v20.10192.1 (2026-12-29) changed managed configuration.